# Design Note: Turning the Audit Into a Shared /pattern-audit Skill

**Context.** A pattern consistency audit in Claude Cowork finds the existing surfaces that already solve a design problem and recommends a pattern to reuse. It should run before any new pattern enters review, so that "did we check what already exists" is settled ahead of crit week.

**Approach.** Save the audit as a skill that the whole design org can call with one line, swapping the pattern name each time. The request to Claude is:

```
Save this as /pattern-audit. It should take a pattern name, search Figma, the codebase, and Amplitude for existing instances, and write the side-by-side with a reuse recommendation to Design-system/Audits/<pattern>.md.
```

**Related option.** Skills from a plugin, such as `/design-handoff` in the Design plugin, are starting points. A user can customize one with their own practices and expertise through a few minutes of conversation, or save finished work as a skill of their own:

```
Make what we've done in this task so far into a skill, or edit the /design-handoff skill with my feedback.
```

**Supporting setup.** A project created from the design-system folder keeps the component inventory and ownership map attached each time Claude runs an audit.

**What the skill carries.** Once customized, `/pattern-audit` holds the team's component inventory, its ownership map and its performance lookups.

**Rollout.** Share the skill with teammates. Every designer then runs the same check before crit, and the design system stops accumulating several ways to do one thing.